A customer opens your app's approval page hoping to pick a different Claude organization of theirs, but the only choice shown is the organization that is already linked. That is expected behavior for Linked billing in Claude Platform OAuth (beta). The connection, the record tying the customer's Claude organization to their user profile in your organization, has to end first. To bill them through the other organization, unlink the customer and link them a second time.